A nightly job at a university system on Claude Enterprise reads plugin versions across campuses, and two rows fail: one with a 400 and one with a 404. The job calls Get Plugin Version in the Claude Plugins API with a `read:org_audit` key created for all of the parent organization's linked organizations, and it selects each campus through the `organization_id` query parameter.

The status codes point to different problems with that parameter. A 400 is returned when the value is neither an organization UUID nor an `org_`-prefixed ID, as happens when a campus name lands in the column. A 404 is returned when the organization is not a child of the key's parent, or when the Plugins API is not available there, as with Claude Platform (Claude Console) organizations and organizations with HIPAA readiness enabled.